The code execution tool in the Claude API performs all of its operations, Bash commands and file operations alike, inside a secure, sandboxed container. That container has no internet access. As a result, Claude can't download packages at runtime, and the code it writes can rely only on the libraries that are pre-installed in the container.